A vendor portal, an internal dashboard or a web app behind a login may have no connector for Claude Cowork, but that does not put its data out of reach. Claude can read such pages and interact with them directly by way of a browser extension called Claude in Chrome. People on enterprise plans should be aware that some of those plans may not offer the extension.